**Cloud sessions won't load in Claude Code for VS Code**

If the Claude Code VS Code extension reports `Couldn’t load cloud sessions`, `Cloud sessions could not be loaded`, or `Cloud sessions could not be read right now`, consider whether your network's proxy inspects TLS traffic. You might also see `Your organization's policy could not be checked`, and on earlier versions the wording is `Remote server is not connected`. All of these can appear when the **Cloud** tab fails behind a TLS-inspecting proxy whose certificate Claude Code does not trust yet.